`API_FORCE_IDLE_TIMEOUT` turns Claude Code's body idle timeout on when it holds a truthy value. Because that is all a truthy value does, Claude Code applies it without the security approval dialog when an organization on Claude for Teams or Claude for Enterprise delivers it through server-managed settings. Other non-empty values show the dialog in sessions that ask for approval. Versions before v2.1.248 showed the dialog for any non-empty value. From v2.1.248, this block needs no approval:

```json
{
  "env": {
    "API_FORCE_IDLE_TIMEOUT": "1"
  }
}
```